**We're generating agent definitions from a big internal catalog. How many tools, skills and MCP servers can one Claude Managed Agents agent hold before we hit a ceiling?**

Each list on the agent has its own cap in the Managed Agents beta. `tools` takes at most 256 entries and `skills` at most 500. `mcp_servers` is the tightest at 20, and each server's name must be unique, so have your generator check for duplicate names.

If you also tag agents with catalog information, watch the `metadata` field. It allows up to 16 key-value pairs. A key can be 64 characters at most, and a value 512 characters at most.